"Claude for Google Workspace needs a Claude account" is a message shown by the beta Claude extension for Google Docs, Sheets, and Slides. It appears when you previously signed in to a Claude add-in with an API key, Amazon Bedrock, Google Vertex AI, or a gateway. The Google extension accepts only Claude account sign-in, which includes SSO (single sign-on) if your organization uses it. API keys and cloud-provider sign-in are not supported there.